# How to vet a new Claude Platform feature as a latency lever

A latency lever is a change that shortens a wait, or the part of it a user notices. New features, models and settings on Claude Platform can be levers that no existing list covers. This procedure screens them.

**Step 1: Test for candidacy.** Something qualifies if it could deliver at least one of these:

- fewer calls
- a shorter time to first token (TTFT)
- fewer output tokens
- faster output
- less time spent outside the model

**Step 2: Read the feature's own documentation page** before proposing it.

**Step 3: Classify it by what it changes.**

- *Request and display setting*: aims to shorten the wait, or its visible part, without changing what the model can do.
- *Loop and output change*: alters what the model sees or writes.
- *Tradeoff*: exchanges dollars, capability or answers for seconds.

**Step 4: Be exact about the effect.** A known lever shows why. The `display` field on the Claude API thinking configuration chooses among three behaviors during thinking: streaming nothing readable, a readable summary, or the short progress notes some models write between tool calls. Selecting nothing readable might look like a way to skip thinking, but the thinking still runs in full, and only the start of the following text can move earlier. It therefore belongs with request and display settings. Turning thinking off is a different lever, and a tradeoff.

**Step 5: Run the eval.** A newly discovered lever faces the same quality check as established ones, whichever kind it is.